**Q: Odd pattern: our Claude API requests fail whenever they use an image URL, the web fetch tool, or an MCP server. Those seem unrelated. Is there a common cause?**

There can be. Look at `error.details.error_code` in the response from `POST /v1/messages`. The code `organization_url_fetch_disabled`, sent with HTTP status 400, means Anthropic has turned off URL image and document sources, the `web_fetch` tool and `mcp_servers` for your organization, so the request cannot use any of them.

Don't confuse it with `organization_media_urls_disabled`, which has HTTP status 403. That code means an admin of your own organization turned off URL sources in the Console, so a request cannot give an image or document by URL.